**Iterating streams and seeing unknown events in Go**

When a stream delivers a server-sent event (SSE) under a name that anthropic-sdk-go does not recognize, the client yields it; this behavior arrived on 2026-10-20 in release 1.83.0 of the Anthropic Go SDK. For looping over an SSE stream or an auto-pager with an iterator, the relevant release came about two weeks earlier. On 2026-10-07, version 1.79.0 gave both of them an iterator named `All()`.